"Is that ceiling per day, per call, or for the life of the account?" asks the co-founder of a meditation app that writes personalized scripts with Claude. The app's developer has seen a cost cap mentioned and must explain which period it covers.

The period is a month. On the Claude API, a spend limit is the maximum monthly cost that an organization can incur for API usage. It belongs to the organization's usage tier, the level that sets its limits. Rate limits are a separate matter: they cap requests and tokens per minute.

The right comparison is therefore the app's projected API cost for a whole month against the spend limit. The developer can read the current figure in the Claude Console at `https://platform.claude.com/spending/spend-limits` and can request higher limits if the projection exceeds it.